**Pointing a computer use agent at Claude Opus 5.5**

Changing an agent's model to `claude-opus-5-5` on the Claude API breaks requests that declare the tool type `computer_20251124`. They return a 400 `invalid_request_error` stating that the model `does not support tool types`, followed by that type's name. The cause is a mismatch between model and computer use tool version, a general rule that applies to any version a model doesn't accept. A beta header for the version is no workaround.